**Responding to `thread_fingerprint_mismatch`**

`thread_fingerprint_mismatch` has status 400 and concerns a message thread's fixed fields, the request settings that must stay the same across the thread. Message threads are a Claude Messages API beta using the `message-threads-2026-08-12` header. You can either keep those fields unchanged on every request or start a new thread with `"thread": {"type": "create"}`. A top-level `cache_control` is one fixed field. On the Claude API, adding or dropping `fallbacks` mid-thread also returns this error, although the value of `fallbacks` may change.